**How the ICD-10-CM Coding Skill Builds a Claim**

The ICD-10-CM Coding Skill, found at `skills/icd10-cm` in the Claude for Healthcare plugin of the anthropics/healthcare GitHub repository, extracts billable ICD-10-CM diagnosis codes from clinical notes the way a professional coder builds a claim. Its input is a clinical note, such as a visit note, an encounter summary or a discharge note. Its output is the set of diagnosis codes that a coder would submit on the claim for that encounter. Three steps lead from one to the other.

*Claim selection* decides which conditions belong on the claim. The reason for the visit goes on, and so do the conditions managed during the visit. History mentions, uncertain diagnoses and symptoms already explained by a coded diagnosis stay off.

*Documented specificity* governs how detailed each code is. The skill codes exactly what the clinician documented. When the note doesn't subtype a condition, the code is an unspecified one, and when the note does subtype it, the code is specific. Complications are never inferred from labs or imaging alone.

*Verified lookup* means that every code is confirmed against a current ICD-10-CM source rather than recalled from memory. Changes made to the code set after 2022, of which F32.A is the example that the skill's README gives, are therefore handled correctly.

The skill assists coding workflows and does not replace review by a certified coder. Final responsibility for the claim remains with the billing provider.